An Anthropic Console API key won't get you to Claude Code cloud sessions or to Remote Control, which connects your phone to a session on your computer. Access through a third-party provider such as Amazon Bedrock won't either. Both features depend on a claude.ai account. In the Claude mobile app for iOS and Android, the login to use is therefore the claude.ai account you already use for Claude Code, with the matching organization if you are a member of one.